Claude Managed Agents cut Notion's prototyping time even at the early prototype stage, according to product manager Eric Liu, who said the company saw 12 hours of prototyping work collapse into about 20 minutes. He recalled prototyping new Notion features with the company's task board workflow: he dragged about 30 tasks to start, went for a snack, and came back to find all the prototypes made. Liu then tagged in a teammate, and the two worked on the same output together in Notion.